**A customer asked me how one of our features works, and honestly I'm not sure anyone on my shift knows. How would Anthropic's customer-support plugin approach a product question like that?**

For a product question, the plugin's `/draft-response` skill normally leads with the direct answer. It then provides relevant documentation links and, if needed, offers to connect the customer with the right resource. Your case, where the answer isn't known, is covered explicitly in three steps: say so honestly, commit to finding out, and give a timeline. The customer thus learns that you don't have the answer yet, that you will look for it, and when to expect it.